A team that holds AWS credentials and wants to edit work item metadata signs its curl request with two options and adds two headers:

```bash
--aws-sigv4 "aws:amz:$AWS_REGION:aws-external-anthropic"
--user "$AWS_ACCESS_KEY_ID:$AWS_SECRET_ACCESS_KEY"
-H "x-amz-security-token: $AWS_SESSION_TOKEN"
-H "anthropic-workspace-id: $ANTHROPIC_AWS_WORKSPACE_ID"
```

The options provide SigV4 signing, while the headers pass the session token and the workspace. The request goes to `https://aws-external-anthropic.$AWS_REGION.api.aws/v1/environments/$ENVIRONMENT_ID/work/$WORK_ID`. This is how the beta Update Work Item endpoint is reached on Claude Platform on AWS.